**Q: I thought I had to add `anthropic-version` to every Claude API call myself. Is that so with the TypeScript SDK, and can I change the value?**

You don't need to add it. The Anthropic TypeScript SDK sends the `anthropic-version` header automatically, set to the API version for the SDK's major version.

An override is possible per request. Pass `headers` in the second argument to `client.messages.create()`:

```typescript
const message = await client.messages.create(
  {
    max_tokens: 1024,
    messages: [{ role: "user", content: "Hello, Claude" }],
    model: "claude-opus-5-6"
  },
  { headers: { "anthropic-version": "My-Custom-Value" } }
);
```

Be careful with this. Overriding the header might leave you with incorrect types and cause other unexpected or undefined behavior in the SDK, so do it only if you need to.